A consultant working from a hotel room can't get any response from Claude Code. She is about to sign out and back in, guessing that her login broke.

The wording of the error shows which category to check first. The Claude Code error reference classifies these messages as network errors:

- `Unable to connect to API`
- `Unable to connect to API (INVALID_PURPOSE)`, or `INVALID_PURPOSE` appearing during setup or `/login`
- `Connection refused —`
- `Can't reach the API server —`
- `No internet route —`
- `Couldn't connect through your proxy`
- `Connection dropped`

Each of the last five comes with an error code in parentheses. `INVALID_PURPOSE` belongs under Network even when it turns up in the middle of `/login`. If her message matches any line here, the Network entries are where she finds its meaning and recovery steps.